`constraint_violations`, `missing_register` and `ambiguous_register` each have a distinct entry shape in the worked example of the claude-for-manufacturing plugin's intake form contract. A `constraint_violations` entry has `constraint`, `requested`, `plant_capability` and `source`. A `missing_register` row has `line_no`, `field`, `why_it_matters` and `should_have_come_from`. An `ambiguous_register` row has `line_no`, `field`, `values_found` and `why_it_matters`, and every value found carries its own `source_ref`.

```yaml
missing_register:
  - line_no: 1
    field: packaging
    why_it_matters: "Anodized parts ship with interleaving; unpriced if unstated."
    should_have_come_from: "customer terms page"

constraint_violations:
  - constraint: "true position on 3-axis milling"
    requested: "0.0005 in"
    plant_capability: "0.002 in demonstrated"
    source: "## Plant context, site Fairview capability"
```